The Anthropic SDKs retry failed Claude API calls on their own when the status is 429 (rate limited) or 5xx (server-side errors), using exponential backoff. `max_retries` customizes this, and its default is:

```
max_retries=2
```

One kind of 429 is not helped by retrying. When an organization reaches its usage tier's monthly spend cap, the response has no `retry-after` header and retries fail until access resumes.